**confluence, google-drive, notion and enterprise-search plugins**

The confluence, google-drive, notion and enterprise-search plugins in anthropics/claude-tag-plugins give @claude (Claude Tag) access to documents and knowledge. The confluence plugin searches pages, reads, creates and updates content, and covers spaces and comments. The google-drive plugin searches, reads, uploads and shares files, and it also covers folders and Docs/Sheets export. The notion plugin covers search, pages, databases, blocks and block children. The enterprise-search plugin searches across all connected sources, reads documents and submits relevance feedback.